**Q: I'm new to protocol writing and curious how Anthropic's clinical-trial-protocol-skill splits up the document. After the research is done, what does each step write?**

In Full Protocol Mode, the clinical-trial-protocol-skill in anthropics/healthcare first runs Step 0 (collecting device or drug information) and Step 1 (researching similar protocols). Four steps follow:

- **Step 2, Protocol Foundation:** sections 1-6, covering foundation, design and population.
- **Step 3, Protocol Intervention:** sections 7-8, the intervention details.
- **Step 4, Protocol Operations:** sections 9-12, covering assessments, statistics and operations.
- **Step 5, Generate Protocol:** creates a professional file ready for stakeholder review.

The skill's README describes the generated protocols as preliminary, not an official FDA or IRB determination or approval.